**Q: I set `--load-rate` in the MCP Inspector and the latency numbers look great, so my server handles that rate, right?**

Not necessarily. `--load-rate` is closed-loop by default, meaning that a slot (a scheduled call start) is dropped when no worker is free to take it. A server too slow for the rate is therefore sent fewer requests, and its latency looks healthier than what its users would see.

Add `--load-open-loop` to keep the rate grid as the arrival schedule instead:

```bash
mcp-inspector --cli <server> --method tools/call --tool-name search \
  --tool-arg query=mcp --load --load-rate 40 --load-duration 30 --load-open-loop
```

The flag needs either `--load-rate` or `--load-step-by rate`. With the latter, all stages of the stepped run are open loop.